**Question:** I always believed that Claude on the API has no way to carry anything between separate conversations. Has that changed?

**Answer:** There is a tool for it. The memory tool launched in beta on September 29, 2025, enabling Claude to store information and consult it across conversations. A coding assistant, for example, could store a project's naming conventions in one conversation and consult them in a later one. On February 17, 2026, the memory tool stopped requiring a beta header. Keep it distinct from context editing, which launched in beta on the same September date: context editing manages the context of a conversation automatically, while the memory tool works across conversations.